# Decision Guide: Which Document Answers Which Question in Task 1

Task 1 (Company Research) of the initiating-coverage skill, in the equity-research plugin of Anthropic's anthropics/financial-services repository, ties particular questions to particular documents. The SEC filings below apply to public companies.

**If the question is what the business does or what risks it discloses,** open the latest 10-K. It provides the business description, risk factors, MD&A (management's discussion and analysis) and financials.

**If the question is what happened in recent quarters,** read the recent 10-Qs, which give quarterly updates.

**If the question involves an acquisition, a management change or another material event,** look at the 8-Ks.

**If the question is about the board or executive pay,** use the DEF 14A proxy statement, which covers board composition and executive compensation. Both topics appear in the governance assessment of Step 3 (Management Research). That assessment looks at board composition and independence, key board members and their backgrounds, the percentage of insider ownership, and the structure of executive compensation.

**If the question is an executive's background,** combine the DEF 14A with the person's LinkedIn profile and press interviews, and note their tenure. Step 3 does this for 3-4 key executives. The CEO and CFO are always included, plus two further C-suite leaders such as a COO or CTO.

**If the question is who the company competes with,** check the 10-K for the company's own list. Step 4 (Competitive Intelligence) calls for 5-10 names across direct, indirect (substitute solutions) and emerging (disruptor) competitors. For each rival's products, positioning and differentiators, turn to its website and, if it is public, its SEC filings. Estimate market share only where data is available.